A to-do list for an aquarium's water-quality reporting agent includes the item "copy the environment key into the sandbox namespace by hand". The developer can strike it off.

On Kubernetes, installing the `cma-server` Helm chart of self-hosted Claude Managed Agents does that work. With an `environments` entry of `name: default` and `namespace: cma` in `cma-server-values.yaml`, the install creates the environment `default` and stores its key in the Secret `cma-environment`. That Secret is in the namespace `cma`, where the dispatcher and sandbox pods run.

To see the result, she reads the log of the job in the server's namespace:

```bash
kubectl -n cma-server logs job/cma-server-environment-default
```

The command prints one line that starts `filled Secret cma/cma-environment`, which names the namespace and the Secret.